**Standard tool use or programmatic tool calling: when to switch?**

Two situations favor programmatic tool calling in the Claude API, the server-side feature where Claude composes tool calls into a script running in the code execution container.

The first is a long chain of calls. Standard tool use makes a round trip through Claude for each one, so latency and tokens pile up as the chain grows.

The second is bulky intermediate data. Suppose a tool returns a large set of records and only a handful matter. Under standard tool use the entire result enters Claude's context. With programmatic tool calling, the result goes to the script, which filters it before anything reaches the context window, and Claude sees only the final output.